**My HTTP library offers several array styles for query strings. Which one for spend limits?**

*The options are brackets, commas, indices and plain repeat. The target is the Claude Enterprise Spend Limits API.*

Choose brackets. List parameters in the Spend Limits API use bracket notation: the parameter name followed by `[]`, repeated once for every value. Two user IDs look like this:

```text
user_ids[]=user_01AbCdEfGh&user_ids[]=user_01JkLmNoPq
```

A third ID would add a third `user_ids[]=` pair. The other list filters, `period[]`, `status[]` and `actor_ids[]`, follow the same pattern. If you paginate, send the same values on every page, because changing them while reusing a cursor returns a 400.